Workload authorization grants are short-lived signed grants in Claude Managed Agents. A grant lets an agent call an OAuth-protected MCP server as itself, and it leaves you with no secret to store. The feature is grouped under vaults, the Managed Agents stores of per-user credentials for third-party services.